The Synapse.org connector can bring provenance information for Synapse entities into Claude. Provenance here covers a file's processing history and a dataset's data lineage and upstream dependencies, and it helps a researcher understand past data processing. One example prompt is "Show me the data lineage and upstream dependencies for the dataset syn68719289". Each project's access controls govern what data can be reached.